The `/claim-chart` skill, part of Anthropic's litigation-legal plugin in the anthropics/claude-for-legal repository, includes a rule about how chart cells are written. It tells Claude to apply apostrophe-prefix neutralization, placing an apostrophe in front of the value, before writing any cell value that starts with one of six characters. Those characters are `=`, `+`, `-`, `@`, a tab, and a carriage return (CR).